Priya, a procurement specialist at a logistics firm, keeps a spreadsheet of every installed application and the terms that cover it. Her IT team has deployed Anthropic's desktop app with inference running through the company's cloud provider, and she assumed the cloud contract belonged in the license column.

It doesn't. The setup is Claude Desktop on third-party (3P) mode, in which the app routes model inference through a provider that the customer configures. Use of the Claude Desktop application, 3P mode included, is subject to Anthropic's Commercial Terms of Service at https://www.anthropic.com/legal/commercial-terms. Priya should enter those terms as the license for the app. The provider agreement gets its own line, because inference usage is billed by that provider and is subject to the company's agreement with it.